**Q: I want to set policy attestations on beta user profiles. I've been passing `user-profiles-2026-09-04` as my beta value. Is that the right one?**

No. As of version 2.17.0 of Anthropic's `ant` CLI (2026-12-07), reading or writing `policy_attestations` required passing the beta value `platform-efs-attestation-2026-11-05`, and the beta user profiles resource stopped sending a beta value by default. Each value in `policy_attestations` is an object, or null to withdraw that attestation. The eligibility list methods (list, retrieve and download) send that beta value themselves, so you don't add it for them. Passing `user-profiles-2026-09-04` or `user-profiles-2026-08-18` returns that older format, which the updated types do not describe.